`sudo cat data/own-ca/ca.crt` prints the old certificate of the certificate authority (CA) that you supplied to a Docker Compose Claude Enterprise MCP tunnel. Store it in your secrets manager with the old `ca.key`, only before the first run of the command below, which overwrites the old files and then runs setup. Going back needs both, so keep them until the old CA is revoked.

```bash
sudo install -m 0400 -o 65532 -g 65532 /path/to/ca.crt /path/to/ca.key data/own-ca/ &&
  docker compose run --rm -T setup
```

Work in the deployment directory, on the first host if you added hosts; `/path/to` is the new CA's directory.